`x-api-key` is the wrong home for an access token obtained through `ant auth login`, the login command of the `ant` CLI. The Claude API keeps that header for API keys alone. An access token is sent as a bearer token in `Authorization`, so a `curl` command authenticated with CLI credentials carries this line and leaves `x-api-key` out:

```bash
-H "Authorization: Bearer $(ant auth print-credentials --access-token)"
```